**What is MAIA in the Claude marketplace?**

MAIA is a geospatial research engine, meaning a tool that researches questions about places. It is listed in the Claude marketplace on claude.com, where its tagline reads: "The geospatial research engine: get answers from the physical world, built as map and table datasets." Its geographic scope is the United States, and within that scope the listing says a question can come from any field. The form of the output sets it apart from a plain chat reply, because MAIA assembles what it finds about the physical world into datasets that pair a map with a table.